A branch name that the repository does not have produces a report with `valid: false`, while a malformed value produces HTTP 400. That split applies to `ref` on `POST /v1/organizations/plugin_marketplaces/validate_repository`, the Plugins API's Validate Plugin Marketplace Repository endpoint for Claude Enterprise organizations. Malformed means empty, over 255 characters, containing `..`, or using characters beyond ASCII letters, digits, `.`, `_`, `-`, `+`, and `/`. Whatever passes those rules and is not a 40-character SHA, such as a shortened commit hash, gets looked up as a branch.